**Q: Our Go service defines one Claude Managed Agent that calls GitHub's MCP server. Where do the secrets for that server live?**

They live in a vault, the Managed Agents object that holds credentials for MCP servers. The agent definition only says which server exists, by name and URL, and carries no auth:

```go
MCPServers: []anthropic.BetaManagedAgentsURLMCPServerParams{{
    Name: "github",
    URL:  "https://api.githubcopilot.com/mcp/",
}},
```

Credentials join at session creation. In `anthropic.BetaSessionNewParams`, list the vault or vaults that contain credentials for the MCP server URLs the agent declared:

```go
session, err := client.Beta.Sessions.New(ctx, anthropic.BetaSessionNewParams{
    Agent:         anthropic.BetaSessionNewParamsAgentUnion{OfString: anthropic.String(agent.ID)},
    EnvironmentID: environment.ID,
    VaultIDs:      []string{vault.ID},
})
```

`VaultIDs` is a string slice, so a session can attach more than one vault. These calls sit under the Go SDK's `client.Beta` namespace.